**Customer-managed key: timing and side effects**

A customer-managed key, which is an encryption key you create in your own key management service and register with Anthropic, may not apply immediately in Enterprise Frontier Safeguards (EFS), a beta on Claude Platform. When the workspace already serves traffic, up to a day can pass between saving and the key taking effect. The key also turns off some features, and its attachment to the workspace is permanent.